**Git tags and organization sync on claude.ai**

Git tags are not read by organization sync, the process that delivers an organization's own plugins from its repository to members' claude.ai accounts on a Team or Enterprise plan. Creating a tag by itself releases nothing to members. Organization sync reads the repository's default branch instead, so a new plugin version has to be on that branch, and members get it after the marketplace syncs.